In Anthropic's Small Business plugin, the inventory-planner skill tells Claude to seek purchase order approval per vendor, not per buy list. A buy list is the set of items to be reordered, and it can span several suppliers. The skill's own illustration is an owner who may want the Ferguson order today and the Watsco order next week. It warns that forcing an all-or-nothing yes gets a no.